Priya maintains an internal server that lets an AI assistant see her company's design files. The library has grown to tens of thousands of files, and her server still answers a request for the list by sending every entry in one enormous message. She has started sketching her own scheme for splitting the list into batches.

Her server speaks the Model Context Protocol (MCP), which already has this mechanism. MCP supports pagination for list operations that may return large result sets, so a server can yield results in smaller chunks rather than all at once. Under specification version 2026-07-28, Priya's server answers `resources/list` with the current page of results and, if more results exist, a `nextCursor` field. The client sends that value back as `params.cursor` in its next request to get the following chunk.